**Q: Definely plugin for Claude: which tools handle getting a document in and ready?**

The two relevant tools are `definely_upload_document` and `definely_prepare_document`. The first is named for uploading a document and the second for preparing one. Among the 20 tools shown on Definely's Claude marketplace listing, these are the only two whose names start with `definely_`; the remaining 18 start with `get_`, `find_` or `fetch_`. Definely's plugin offers structured contract review tools for legal teams, and its other tools cover document structure, defined and undefined terms, cross-references, vault search, and proofing and issues.